**Using a gateway without handing out gateway keys**

An organization that prefers not to give each Claude Code developer a key for its LLM gateway can rely on the accounts those developers already have in Okta, Microsoft Entra ID, or another OpenID Connect provider, as long as the provider requires no client secret. The gateway must accept that provider's tokens, and Claude Code must be pointed at it with `ANTHROPIC_BASE_URL`. This feature is sign-in with company accounts, configured through the `inferenceIdpOidc` setting and available from Claude Code v2.1.347.